**Installed by default** and **Required** are the two ways an organization on a Team or Enterprise plan can install a Claude plugin for its members. With **Installed by default**, the plugin is already in the member's plugins list at claude.ai/customize/plugins/yours without them adding it, and they can turn it off. With **Required**, the plugin is installed and always on, and the member can neither turn it off nor remove it.